Claude for Word can be asked to work through a counterparty's markup, meaning the changes that the other party has marked in a document. Anthropic's December 16, 2026 changelog entry says that when tracked changes mode is on, every edit Claude makes is returned as a tracked change. The condition matters: the entry ties this behavior specifically to tracked changes mode.